**Q: What kinds of cookies do Anthropic's websites set? I just want the overview.**

Anthropic sorts the cookies on its websites into three categories: necessary cookies, analytics cookies and marketing cookies. The necessary group handles basics such as authentication and security and cannot be refused. The analytics and marketing groups are not required to deliver Anthropic's Services.

Anthropic publishes a table for each category in its Privacy Center, giving every cookie's name, purpose, domain, lifespan and whether it is first or third party. Those tables may be updated from time to time, so the list can change. For the reasoning behind the cookies, meaning how and why Anthropic uses them, read Anthropic's Cookie Policy.